Create Bundle Credential (`POST /v1/organizations/claude_tag/bundles/{bundle_id}/credentials`), the Claude Tag endpoint in Anthropic's beta organization API that adds a credential to a Bundle, does not try the secret against the service, and no response returns the secret. The request can be sent again after a timeout or a 5xx, since it returns 409 if the credential was already stored.